Marcos designs websites for small clients, and his newest one, a guitar teacher, has a nearly empty Kajabi site. It needs articles, a sign-up page, a menu across the top and some images. He checks whether Claude has the tools to fill it in.

Nine site and content tools appear in the Kajabi connector for Claude. `create_blog` and `create_blog_post` cover the blog and its articles. `create_landing_page` and `create_form` cover the sign-up page and a form. `create_navbar` and `create_navbar_link` handle the navigation bar and its links. The remaining three are `create_post`, `create_announcement` and `add_media`, the last being the tool for adding media. The connector lets Claude manage a creator business directly inside Kajabi, including publishing blog posts and landing pages, so Marcos can add it from the Claude marketplace and request each piece.